The Low Latency Voice Assistant Notebook is the interactive guide in the ElevenLabs <> Claude cookbook, in Anthropic's claude-cookbooks repository. It teaches how to use ElevenLabs for speech-to-text transcription, how to generate Claude responses and measure latency, how streaming reduces time-to-first-token (the wait for the first token of a response), and how to stream text-to-speech for faster audio playback. Performance metrics and comparisons at each step show the impact of each optimization.